Finding material on Unsplash from within Claude is the job of seven search-related tools. Going by their names, four of them target a kind of result: photos (`search_photos`), illustrations (`search_illustrations`), collections (`search_collections`) and users (`search_users`). The names `search_by_image` and `upload_image_for_search` point to searching with an image, and `search_related` completes the group. These tools belong to the Unsplash plugin, listed in the Claude marketplace at claude.com/marketplace/plugins/unsplash.